**Q: We currently absorb every Claude API charge that our product generates and invoice clients afterwards. I was told the API key's owner always has to pay. Still true?**

Not in every case. On November 17, 2026, Anthropic launched Linked billing in beta. It lets your customers pay for the Claude usage in your app through their own Claude organization. The beta header is:

```
user-profiles-billing-2026-10-01
```

Check eligibility before you change your invoicing: Linked billing works for customers whose organization pays Anthropic directly for API usage. Each customer first links their organization, and after that your requests choose who pays through the `billing_policy` field.